Given a Python list of prompts that Claude Opus 5.6 should answer asynchronously, a list comprehension can turn each prompt into a batch entry with its own unique `custom_id`. The Messages parameters go inside `MessageCreateParamsNonStreaming`, which is wrapped in a `Request`. The Anthropic Python SDK call that sends the whole list to the Message Batches API is `client.messages.batches.create`, through its `requests` argument.

```python
import anthropic
from anthropic.types.message_create_params import MessageCreateParamsNonStreaming
from anthropic.types.messages.batch_create_params import Request

client = anthropic.Anthropic()
prompts = ["Hello, world", "Hi again, friend"]

batch = client.messages.batches.create(
    requests=[
        Request(
            custom_id=f"prompt-{i}",
            params=MessageCreateParamsNonStreaming(
                model="claude-opus-5-6",
                max_tokens=1024,
                messages=[{"role": "user", "content": text}],
            ),
        )
        for i, text in enumerate(prompts)
    ]
)
```